A consultancy that builds voice-ordering kiosks for cafés deploys some clients on Claude Platform on AWS and others on Claude Models on Google Cloud (Anthropic managed). Its provisioning script treats both as "cloud: same location limits", and a new hire doubts that.

The doubt is justified. Data residency has two kinds of workspace setting: workspace geo, for where data is stored at rest, and the workspace's inference geo settings (`default_inference_geo` and `allowed_inference_geos`), for where the model runs. Claude Platform on AWS makes workspace geo non-configurable. The Anthropic-managed Google Cloud platform locks more: workspace geo and the workspace's inference geo settings are both non-configurable.

The script therefore needs two branches. The Google Cloud branch drops any step that sets a workspace default, and kiosks there send `inference_geo` on each Messages API request.